Anyone looking in the Claude Marketplace on claude.com for help speeding up design work will find a plugin aimed at that goal. Its stated scope begins at exploration and continues through to pixel-perfect specs. This plugin is named Design, and its listing opens with the words "Accelerate design workflows."